Two moments matter to the security, legal, and compliance teams of a Claude Enterprise organization. One is the instant before a request goes to the model, and the other is any later point when someone needs to know what happened. Anthropic serves this single audience with a feature for each moment: Inference hooks handle the time before inference runs, and the Compliance API handles retrieval after the fact.